Self-hosted Claude Managed Agents is available on request, and the request goes to your Anthropic account team. With this offering, your own server connects to Model Context Protocol (MCP) servers from inside your network. If you belong to a Claude Console organization that already has access, sign in to the Claude Console at https://platform.claude.com and switch to that organization.